**Q: My script retries 409s, but this one keeps coming back as `skill_name_taken`. What is it colliding with?**

It collides with a skill that your organization already has. The Claude Enterprise Plugins API returns `409 skill_name_taken` from `POST /v1/organizations/plugins/{plugin_id}/versions` when two conditions hold: the plugin is in the library marketplace, and the version you are uploading adds a skill with the same name as an organization skill.

You have two ways out. Rename the skill in your plugin and upload again, or remove the organization skill in claude.ai.

Have the script separate the two conflict types. A short retry suits the `409` with no `error_code`, which signals an upload or served-version change still in progress. `skill_name_taken` needs one of the two fixes above.